Hana runs customer support tooling and would like to decide, once for the whole Slack workspace, how Claude joins conversations. She looks for a workspace-wide switch and wonders why she cannot find a stored value there.

The beta Claude Tag API describes how Claude takes part in a Slack channel with `BetaClaudeTagReplyMode`, and a channel alone stores one. A workspace does not hold a reply mode, so Hana has to set it on each channel that should have one.

Four types exist:

- `BetaClaudeTagReplyModeAutomatic`
- `BetaClaudeTagReplyModeMentionOnly`
- `BetaClaudeTagReplyModeAlwaysAwake`
- `BetaClaudeTagReplyModeThread`

The list is open, since more types can be added. When Hana's script reads a channel's `reply_mode`, it needs a fallback branch for a type that it does not recognize.